# Questions and answers on the Anthropic Python SDK v1 migration

**Which guide applies to my upgrade?**
That depends on the target version. For version 2 of the Anthropic Python SDK, follow the migration guide in the Claude API docs. The earlier upgrade, from `0.x` to v1, is covered by the guide in the `anthropic-sdk-python` repository.

**What breaks between `0.x` and v1?**
Several things are removed: the legacy Text Completions API, deprecated request parameters, deprecated type aliases and exports, and deprecated helper arguments and behaviour. Other things behave differently. `.with_raw_response` returns the new response classes, header names are matched without regard to case, and header values given as `bytes` no longer work. Bedrock users have two more items, since a region is now required and unknown streaming events are skipped. Underneath all of this, the HTTP layer moves to `httpx2`.

**What is `httpx2`, and why did the SDK adopt it?**
It is a fork of `httpx` that the Pydantic team maintains. The original `httpx` is no longer actively maintained. The fork is API-compatible and works as a drop-in continuation, keeping the same classes and behaviour and including security fixes.

**I import my HTTP client class from `anthropic`, not from `httpx`. Do I need to rename it?**
No. These re-exports, meaning names that the SDK exposes under its own package, already point at `httpx2` in v1 and work unchanged:

- `anthropic.Timeout`
- `anthropic.DefaultHttpxClient`
- `anthropic.DefaultAsyncHttpxClient`
- `anthropic.DefaultAioHttpClient`

Objects that you construct from `httpx` yourself and pass to the client, such as a transport, do have to come from `httpx2`.